`.appAttest` is an authentication mode in Claude for Foundation Models, the beta Swift package for calling Claude through Apple's Foundation Models framework. Each installation uses Apple's App Attest service to prove that it is a genuine, unmodified build of the app you registered. Anthropic responds by issuing the device a short-lived access token, and usage is billed to your workspace. No API key ships in the app and there is no proxy to operate.

```swift
ClaudeLanguageModel(
  name: .sonnet5,
  auth: .appAttest(clientID: "clid_...")
)
```